**Finding pasted text and avoiding untitled sessions in Claude Code**

Text that was pasted into a prompt and collapsed into a `[Pasted text]` pill can be matched in prompt history with Ctrl+R. Separately, sessions that open with a skill or a prompt-based command used to remain untitled; one begun with `/security-review`, for example, now takes its auto-title from that command. Claude Code 2.1.314 is the version that made both improvements.